**What streaming delivers in Claude Managed Agents**

Streaming a Claude Managed Agents session means reading its events over a server-sent events (SSE) connection, opened in the Python SDK with `client.beta.sessions.events.stream`. Every tool call, every partial message and every state transition reaches your code as soon as the server emits it. That immediacy makes streaming a good fit for watching the agent work while you develop a new workflow. The price is that your code holds a long-lived SSE connection.